A feature such as expense tracking in the anthropics/claude-agent-sdk-demos email agent needs its data defined, displayed, edited and fed from incoming mail. The demo's design spec, the UI State and Components Specification, gives each job its own kind of TypeScript file in its examples. Defining the data falls to a single UI state template (`financial-dashboard.ts`). Displaying it in several forms falls to `.tsx` components (`spending-chart.tsx`, `transaction-table.tsx`). Changing or exporting it falls to actions (`add-expense.ts`), and automatic updates from emails come from listeners (`finance-email-tracker.ts`).